**The `user-added` event in the Zoom Video SDK**

`user-added` is the client event that the custom video guide of the partner-built Zoom plugin for Claude uses to display other participants in a Zoom Video SDK web app. The handler loops over the users in the payload and renders a user only when `user.bVideoOn` is true. Each such participant is drawn at 640x360 with quality 2.

```javascript
client.on('user-added', (payload) => {
  payload.forEach(async (user) => {
    if (user.bVideoOn) {
      await renderParticipantVideo(user.userId);
    }
  });
});

async function renderParticipantVideo(userId) {
  const container = createVideoContainer(userId);
  await stream.renderVideo(container, userId, 640, 360, 0, 0, 2);
}
```